# Runbook: a form-filling turn that fails on its first call

**Applies to:** applications that answer Claude's browser use calls (`browser_toolset_20260801`) in their own executor, the code that drives the browser. The example model is `claude-opus-5-5`.

**Symptom.** Claude sends three calls in one turn: `form_input`, another `form_input`, and `left_click`. The first one targets `{"type": "ref", "ref": "ref_3"}`, and the executor has no live node for that reference.

**Why it happens.** A reference is a tag that the executor handed out in `read_page` or `find` output and linked to an accessibility-node ID, a stored selector, or something equivalent. It belongs to one tab. Navigation in that tab ends its validity, and so does a material change to the DOM. An executor can also cause the problem itself: giving new numbers to a tab's elements before the tab navigates breaks the references Claude is holding, with no signal that anything changed.

**What to do.**

1. Report the failure yourself. The API has no way to notice an unknown or outdated reference. Answer the first block with `is_error: true` and text such as `Error: ref_3 is stale or not found on the current page. Re-read the page to get fresh references.`
2. Skip the second `form_input` and the click, but answer both. Each gets `is_error: true` and exactly `Not executed: an earlier action in this turn failed.`
3. Send the results. After a stale-reference error, `claude-opus-5-5` reads the page again and obtains fresh references.

**No coordinate route here.** `form_input`, like `scroll_to` and `file_upload`, accepts only a reference, so a fresh read is the way forward. The other members that accept a reference are `left_click`, `right_click`, `middle_click`, `double_click`, `triple_click`, and `hover`.